**What will my employees actually see once I block the Claude phone apps? Do they get logged out or emailed a warning?**

Neither. Under the Mobile app restriction setting (Team and Enterprise plans), a blocked user who opens your organization in a blocked Claude Mobile app finds the message "Not available in this app" where the chat would be. Claude Duet may phrase it differently, and older app versions may show a generic error.

They remain signed in, and their personal account and any other organizations they belong to still work. No advance notice goes out to them, so tell people yourself before you turn a restriction on.